Each organization has a share of time for compiling the JSON output schemas sent to Claude Opus 5.6 and Claude Sonnet 5.6. An application that sends many different schemas can reduce that variety, or wait and retry, once the share runs out. The Claude API signals the condition with HTTP 429 and the error code `schema_compilation_rate_limit_exceeded`, while Amazon Bedrock and Vertex AI answer with a 529.